**The `browser_state` block**

`browser_state` is a content block inside a `tool_result` for the Claude API's browser use tool (`browser_toolset_20260801`). It reports tab information such as ID, title, URL, and whether a tab is active. A real executor, meaning the application code that drives the browser, adds this block to the results of navigation and tab-management calls. After a `navigate` call, it can follow a text block in the result's `content` list:

```json
{
  "type": "browser_state",
  "tabs": [
    {
      "tab_id": "tab-1",
      "title": "Documentation",
      "url": "https://example.com/docs",
      "active": true
    }
  ]
}
```